# A trace of one Claude sign-in, message by message

Eight events make up a successful run of Sign in with Claude, a Beta Service whose behavior can change during the beta. They pass among the browser, your back end, and `auth.claude.com`.

| # | From | To | Content |
|---|---|---|---|
| 1 | Browser | Back end | Click on the sign-in button |
| 2 | Back end | Browser | Redirect with a code challenge (Step 1) |
| 3 | Browser | `auth.claude.com` | User signs in and approves the app |
| 4 | `auth.claude.com` | Browser | Redirect with the code, `state`, and `iss` |
| 5 | Browser | Back end | The callback; the back end checks `state` and `iss` (Step 2) |
| 6 | Back end | `auth.claude.com` | The code and the code verifier (Step 3) |
| 7 | `auth.claude.com` | Back end | The ID token |
| 8 | Back end | Back end | Validate the ID token, then create or link the account (Steps 4 and 5) |

The code verifier is a random Proof Key for Code Exchange (PKCE) value, and the code challenge is its hash. `state` and `nonce` are random values created in Step 1, while `iss` names the sign-in's issuer.

Row 5 depends on a cookie. The one that ties the browser to its `state`, `nonce`, and verifier must come along on the redirect from `auth.claude.com`, which calls for `SameSite=Lax`. A dedicated cookie for this purpose allows the main session cookie to stay `Strict`.

Row 8 is ordered: validation, which includes the `nonce` check, comes before any account work.

One option lengthens the trace. A pushed authorization request keeps the authorization URL's values out of the browser, and it adds a request from your back end in Step 1.